**Q: New to this. If a user pastes a link into a message to my Bedrock agent, I assume the web fetch tool is allowed to open it unless I say otherwise. Right? The agent is defined with the Anthropic Terraform provider.**

That's right as far as this setting goes. In the `anthropic_beta_bedrock_agent` resource, `user_input` under `tools.agent_toolset_20260401.configs.web_fetch.url_sources` sets whether URLs in the text of user messages may be fetched by the `web_fetch` tool, and its default is "all". The one other value is "none", which stops URLs in user message text from counting as a source. Unlike the settings for tool results in the same block, `user_input` has no `only` or `except` list. To turn it off:

```terraform
url_sources = { user_input = { none = {} } }
```